Rodrigue Schäfer, Delivery Hero's Vice President of Platform, was building a dedicated team for work beyond Herogen, the company's autonomous software delivery agent. According to the Claude customer story on Delivery Hero, this team was to provide a Claude-based tool stack tailored to the company's internal infrastructure. The stack would carry built-in context for connecting to Delivery Hero's payment APIs, its order APIs and its proprietary infrastructure definitions.